**Should `cert_file` hold the full path on my laptop, something like `/Users/me/mcp-tunnel/data/tls.crt`?**

It should hold the path as the container sees it. In the MCP tunnels quickstart for Claude Platform (research preview), the proxy terminates inner TLS with a certificate signed by a CA you control, and `config/mcp-proxy.yaml` points to the files this way:

```yaml
tls:
  cert_file: /data/tls.crt
  key_file: /data/tls.key
```

Both files actually live in the `./data` directory on your machine. The `mcp-proxy` service in `docker-compose.yaml` mounts that directory with `./data:/data:ro`, so it appears at `/data` inside the container, and the `:ro` suffix makes the mount read-only.